**Quick check on Claude's beta Messages API: if a browser action like `scroll` has no `tab_id`, it just runs on whichever tab is active, correct?**

Correct. In the `browser` toolset, actions such as `scroll`, `scroll_to` and `get_page_text` accept an optional `tab_id`, a string or null that names the tab to act on. When the field is omitted, the action defaults to the active tab. Setting it directs the action at one particular tab. A `get_page_text` input aimed at a specific tab looks like this, with an illustrative ID:

```json
{ "tab_id": "tab-2" }
```

The `switch_tab` action is what makes a given tab the active one.